Direct integration with Shopify's platform for standing up tools was the reason one tool saw heavy use across the company, according to Shopify executive Andrew McNamara, who said it had transformed how Shopify builds internal tools. He also observed efficiency gains from "using these models" that reached beyond coding into content creation, email writing and many other use cases. The tool he credited, in Anthropic's case study on Shopify, was Claude Code.